An Admin API key cannot be used to create a service account, the named non-human identity that federation rules target in a Claude API organization. The credential that does work is an OAuth access token scoped to `org:admin`. Running `ant auth login --scope org:admin` provides one, and a workload identity federation rule is the other route to one. This requirement applies to the Create Service Account endpoint, `POST /v1/organizations/service_accounts`.